**Starting small on a ticket sorter**

A developer at a bike-rental company needs incoming support messages sorted into billing, repairs and bookings. A colleague assumes they must pay for the strongest model to be safe.

The efficiency-first approach to choosing a Claude model suits this job. It begins with a faster, more cost-effective model and has four steps:

1. Start implementation with Claude Haiku 5.5.
2. Test the use case thoroughly.
3. Evaluate whether performance meets the requirements.
4. Upgrade only if necessary for specific capability gaps.

So the developer builds the sorter on Claude Haiku 5.5 and runs a wide sample of real messages through it. If the categories come out well enough, the work stays there. Should testing reveal a particular kind of message that the sorter can't handle to her standard, that identified gap is the reason to move to a more capable Claude model.